Dmitri manages integrations for an online retailer. While tidying up, he finds an old inventory-sync service account that a colleague archived, and he decides to drop its role to `workspace_user` for neatness. The request is refused.

The Claude API's Update Service Account Workspace Member endpoint, reached with `POST /v1/organizations/workspaces/{workspace_id}/service_accounts/{service_account_id}`, changes a service account's role in a workspace, but archived service accounts cannot be updated. A request naming one as `service_account_id` is rejected, whichever `workspace_role` value the body carries.

Dmitri leaves the archived account out of his cleanup and limits role changes to accounts that are not archived. A related rule covers the other ID in the path: an archived workspace makes the endpoint return HTTP 400.